**Interview question with model answer: verifying a Sign in with Claude ID token by hand**

**Question.** Your service receives ID tokens from Sign in with Claude, which is a beta feature, and no library selects the signing key for you. How do you confirm that Anthropic signed a token?

**Model answer.** The token's header has two values I need: `alg`, the algorithm, and `kid`, the key that signed it. I start by fetching the keys from the `jwks_uri` listed in the discovery document. Next I check `alg` against the app's configured algorithm and reject a token that names any other. Then I pick the key whose `kid` and `alg` both match the header. If none matches, I fetch the keys again, and if there is still no match I reject the token. With a matching key, I verify the signature using a cryptography library for my language.

**Follow-up: where does the configured algorithm come from?** It is the **ID token signing algorithm** on the app's **Settings** tab in the Claude Console, either ES256 or RS256. I accept both only while an algorithm switch is under way.

**Follow-up: why not reject on the first missing key?** The keys rotate, so a real token can name a key that my earlier fetch didn't include. A second fetch from `jwks_uri` settles the question.

**Follow-up: the signature is valid. Are you done?** No. The next step is checking the ID token's claims.